# Questions from Claude Pro and Max subscribers about getting support

**What support does my plan include?**
Pro and Max subscribers have full access: all help documentation, Fin (Anthropic's AI support bot) and further assistance from the human Product Support team. Team and Enterprise plan owners and Console Admins have this same level of access.

**Where do I start?**
Sign in to Claude, click your initials or name in the lower left corner and pick "Get help." Choose "Send us a message" to open a chat with Fin, click "Accept," select your issue and provide more details if asked. When you are signed in, the icon in the lower right corner of any Help Center page also opens the support messenger.

**I also build on the Claude API. Is the process different?**
For the API or the Console, log in to your Console account and follow the same sequence from your initials or name in the lower left corner. In a Console organization, direct access to human specialists belongs to Console Admins.

**Will a long chat with Fin use up my allowance?**
No. Conversations with Fin do not impact Claude usage limits or spend limits.

**I pay for Claude but cannot access my account. What can the team do?**
For paid subscribers with access trouble, Anthropic's team can help find login information, process a subscription cancellation and check refund eligibility. Expect to confirm some information first, because these tasks require the team to validate details about your account and the payment method used.